**Questions and Answers: Where the sysVI Concepts Appear in the Code**

These questions concern the sysVI (System Variational Inference) workflow in the scvi-tools skill of Anthropic's bio-research plugin.

*What does "system" mean, as opposed to biology?*
sysVI treats technology, study and lab effects as system variation. Cell type, state and trajectory are biological variation.

*How does the model use that distinction?*
Its encoder and its decoder are both conditioned on system information. The encoder turns input counts into a latent z that stands for biological variation, and the decoder turns z back into reconstructed counts.

*Where does the system information come from?*
It is added during data preparation, alongside within-system batch labels such as samples. The datasets are then joined, and the raw counts are preserved:

```python
adata1.obs["system"] = "10x"
adata2.obs["system"] = "Smart-seq2"
adata = sc.concat([adata1, adata2])
adata.layers["counts"] = adata.X.copy()
```

*Does the workflow's code run the SysVI class?*
No. It calls `scvi.model.SCVI.setup_anndata(adata, layer="counts", batch_key="sample", categorical_covariate_keys=["system"])`. A comment gives `scvi.model.SysVI.setup_anndata(...)` for true sysVI where the installed version provides it, and a note advises consulting the scvi-tools documentation, since access may vary by version.

*Where does the latent representation go, and how is it inspected?*
It is stored with `adata.obsm["X_integrated"] = model.get_latent_representation()`. That embedding feeds `sc.pp.neighbors(adata, use_rep="X_integrated")`, after which `sc.tl.umap(adata)` and `sc.tl.leiden(adata)` run. Integration is checked with `sc.pl.umap(adata, color=["system", "leiden", "cell_type"])`.